**Q: Is there any training I can send new Claude Code users to without spending money on it?**

There's a free one-hour course at https://anthropic.skilljar.com/claude-code-in-action. Anthropic's Claude Code communications kit, a set of draft messages for rolling out Claude Code in an organization, points new users to it. In the Slack/Teams version of the standard launch announcement, it appears as "Free 1-hr course", next to placeholder links for the Quickstart and VS Code.

If you adapt that announcement for your company, the course link is already written out in full. The rest of the message still needs rewriting in your own voice, with real example tasks and the bracketed placeholders replaced.